Inbound sales at Anthropic was once a queue that the team could not keep up with, at tens of thousands of requests every month. By September 30, 2026, sales development leader Carl Johnson wrote, it had become a conversation that any buyer could begin at whatever hour suited them, and reps were using their time more efficiently. What produced the change, in his telling, was a Claude-powered buying agent that Anthropic built on Claude Managed Agents (beta) to answer prospects and take them through to purchase.